**Log line: `timed out after 60000ms, sending SIGTERM to process tree`**

This orchestrator log line, when it appears on every spawn request, confirms that the hook timeout is what stops on-demand runners in a Claude Code self-hosted environment (public beta on Team and Enterprise plans). The `60000` is the `--hook-timeout` value in milliseconds. Look for it when each runner stops about 60 seconds after its `spawn-runner` hook starts, or after your own configured timeout, and the hook then runs again for the same session. In that situation, check whether the hook waits for the runner it starts.